**Q: I write Liquid templates. Is there a Claude Code language server plugin for that, and is it Anthropic's like the others?**

There is one, but Anthropic doesn't maintain it. The code intelligence plugin for Liquid is `liquid-lsp`, and it relies on the `shopify` binary that comes from the Shopify CLI. Shopify maintains the plugin, and Anthropic's official plugin marketplace lists it.

The code intelligence plugins that Anthropic maintains cover C/C++, C#, Go, Java, Kotlin, Lua, PHP, Python, Ruby, Rust, Swift, and TypeScript and JavaScript.

To use `liquid-lsp`, install the Shopify CLI first so that `shopify` is on your `PATH`, then install the plugin. It gives Claude diagnostics in terminal sessions, not in cloud sessions.